A developer at an education nonprofit has cloned anthropics/k12-teacher-skills and wants to understand the shape of the lesson data before adapting the differentiation skill.

The file to study is `differentiation.json`, which Anthropic's k12-lesson-differentiation skill uses as the baseline for a teacher plan and three tier worksheets. It has three top-level parts:

```
theme: {primary: "#…"}
shared: …
documents[]: {id, audience, eyebrow, title, meta,
              sections[]: {heading, blocks[]}}
```

The `theme` carries a `primary` color. The `shared` block holds content registered once so that several documents can use it. The `documents[]` array has four entries, and each is authored as free-form `sections`, where a section is a `heading` plus its `blocks`. To see all of this filled in, the developer can open the skill's worked example, `references/example_differentiation.json`.